Tomás is writing his first Claude Code plugin in a folder on his laptop. He asks Claude Code to describe it with `claude plugin details formatter`, and the command exits `1` with this message:

```text
Plugin "formatter" not found. Run `claude plugin list` to see installed plugins, or pass --plugin-dir <path> to load one from disk.
```

The cause is that `claude plugin details` reports only on a plugin that is loaded. A plugin counts as loaded in three cases: it is installed, Claude Code found it in a skills directory, or it was passed with `--plugin-dir` or `--plugin-url` in the same command. A folder that merely sits on disk meets none of these.

Tomás doesn't need to install his draft. He loads it in the command itself:

```bash
claude --plugin-dir ./my-plugin plugin details formatter
```